An application that needs to call `/v1/agents`, `/v1/sessions` or `/v1/environments` on the Claude API can do so through SDK bindings. These endpoints and their related resources belong to Managed Agents, and Anthropic's SDKs include them with beta status. In a repository, the code turns up under names such as `beta.agents`, `beta.sessions` and `BetaManagedAgents`.